**Incident review: cache reads dropped after per-message thinking budgets shipped**

*System.* A coding assistant on Claude Sonnet 4.6 uses prompt caching and extended thinking, the Claude API mode where `budget_tokens` sets a thinking budget.

*Change.* A release began choosing the budget for each message: 4,000 tokens for simple questions and 8,000 for hard ones. Conversations that switched between the two values stopped reading their earlier messages from the cache.

*Cause.* Changing `budget_tokens` makes cached messages miss, and it can make cached tools and system prompts miss too. Anthropic's counts for a Sonnet 4.6 conversation with a cache breakpoint in the first message show the pattern. The first request, at a budget of 4,000, wrote 1,370 tokens and read none. The second, also at 4,000, read all 1,370 and wrote none. The third raised the budget to 8,000, read 0 and wrote 1,370 again.

*Rejected fix.* One engineer proposed pre-warming the cache for each budget with a `max_tokens: 0` request. With extended thinking that request returns a 400 error, so pre-warming isn't possible.

*Second finding.* The release treated the budget as a cap on thinking. The API doesn't enforce it, and thinking can end below the value or run past it. Only `max_tokens` is a hard limit.

*Actions.*

1. Hold one `budget_tokens` value for the whole conversation.
2. Use `max_tokens` wherever a firm ceiling is required.
3. Plan the move off extended thinking. It is deprecated on Claude Sonnet 4.6 and Claude Opus 4.6, and both models support adaptive thinking and effort. Claude Mythos Preview also supports extended thinking, adaptive thinking and effort.